One example entry in the `lessons.md` template of Anthropic's On-Call Kit is titled "Example: theorized from config instead of checking metrics" and tagged `#process`. It describes an hour spent on a plausible config theory that the metrics did not support. Its rule is to query the data first and then theorize: "Config tells you what *could* go wrong; metrics tell you what *did*." The example notes that the lesson was promoted to rule 5 of the kit's CLAUDE.md.